A hiking-route planner has run its agent's tools on its own servers for weeks using one long-lived credential. Now the developer wants the agent to reach saved trail notes, and she plans to send that same credential with those requests.

That plan will fail. The notes live in a Claude Managed Agents (beta) memory store, and the memory store endpoints reject the environment service key, `ANTHROPIC_ENVIRONMENT_KEY`. They require the per-session `secret`, spelled `Secret` in the C# and Go SDKs. Each work item that her self-hosted worker claims from the queue can carry one, and the worker uses it in place of the environment service key.

Three handling rules apply. Pass the `secret` only into the sandbox that serves that session. Keep it out of images and shared volumes. Never log it.